Inside a ski resort's on-site server room, a private Kubernetes cluster runs a lift-status announcer that can make outbound calls to the Claude API. Nothing on the internet can reach the cluster's token signer, and the developer was preparing to open a firewall hole so that its keys could be downloaded.

Workload Identity Federation handles this without exposing the signer. When registering the cluster as a federation issuer, the developer sets the JWKS source, which determines how Anthropic obtains the public keys for verifying JWT signatures, to `inline` and uploads the key set.

The `https`, port 443 and public-hostname constraints apply only to URLs that Anthropic fetches. In `inline` mode, and likewise in `explicit_url` mode, Anthropic compares `issuer_url` as a string, so it may reference an internal hostname. The value must still equal the `iss` claim in the cluster's JWTs exactly.